Lucia runs analytics for a chain of bakeries and finds the analyst's summaries too long. Her copy of the assistant-ui × Claude Managed Agents quickstart, from the anthropics/claude-quickstarts repository, is already set up, and she wants to change the instructions without ending up with a second agent.

She edits the agent's file, `agents/spreadsheet-analyst.md`. Its prose is the system prompt, and its frontmatter holds the model and tools. Then she runs the command bare, without the `agents environments` arguments used for the one-time setup:

```bash
ant apply
```

A bare `ant apply` publishes a new version of the same agent, and the next session uses it. Each conversation in this app is one session, so Lucia starts a new chat to try the revised instructions.